**Where rule verdicts are stored**

The agent-written `BUSINESS_RULES.md` stays untouched when a person reviews business rules in the review deck of Claude Code's code-modernization plugin. A reviewer's decisions are kept apart from it, in two places: a file for people to read, with the columns `Rule | Verdict | When | Title | Note`, called `RULE_REVIEWS.md`, and a JSON file at `analysis/<system>/RULE_REVIEWS.json`, where `<system>` is the system being modernized.